`anthropic-version` and `anthropic-beta` are optional headers accepted by Delete Bundle Domain, the beta Claude API method that deletes a Claude Tag Bundle Domain. The first is a string, and the second is an array of `AnthropicBeta` values. The documented curl example for the method sends both of them, with these values:

```bash
-H 'anthropic-version: 2026-10-21' \
-H 'anthropic-beta: experimental-claude-tag-2026-10-21'
```